`anthropic::types::messages` contains the types used for extended thinking in the Rust SDK for the Claude API (the SDK is in beta): `ThinkingConfigAdaptive`, `ThinkingDisplayMode`, `OutputConfig`, `EffortLevel` and `ContentBlock`. A request configured for adaptive thinking is sent with the regular messages client. It needs neither `client.beta()` nor `add_beta()`.

```rust
use anthropic::types::messages::{
    ContentBlock, EffortLevel, OutputConfig, ThinkingConfigAdaptive, ThinkingDisplayMode,
};

let message = client.messages().create(params).await?;
```